A network-audit agent on Claude Sonnet 5.5 writes the model's thinking text to an activity feed as it works through tools. On a few runs the feed is blank even though the final answer arrives.

Those runs were refused by a safety classifier and retried through server-side fallback, the Claude API beta enabled by the `fallbacks` field. The request's thinking type is `between_tools`. When such a Claude Sonnet 5.5 request falls back to Claude Sonnet 5, that attempt runs with:

```json
"thinking": {"type": "disabled"}
```

It returns no thinking text, which accounts for the empty feed. Forcing the original type isn't possible, because a `fallbacks` entry's `thinking` can't have the type `between_tools`. The feed's code should accept an answer that has no thinking text.